**Can I model a Plugin's `installation_preference` as a strict enum and throw an error on anything else?**

A strict enum is risky here. In the Plugins API for Claude Enterprise organizations, `installation_preference` is the field of a Plugin installation setting that holds the setting a target (the whole organization or one RBAC Group) has for the Plugin. Four values are named: `required`, `auto_install`, `available` and `not_available`. The list is not closed, though, because a value that the API does not yet name is returned as stored. Code that reads `GET /v1/organizations/plugins/{plugin_id}/installation_settings` should handle the four known values and keep a fallback branch for any other value it receives.